"Self-service data analytics in Slack: how Anthropic deploys Claude Tag for ad-hoc questions" is an article that Anthropic published on August 13, 2026, written by Clement Peng and Lily Zhao. It sets out the five most important things Anthropic's data team had learned over the preceding year about deploying a data analytics agent in Slack, and how to think about distribution, permissions, freshness and observability. The agent it describes is built on Claude Tag, which was in public beta at the time.